**Greenfield Python service on SPIRE that calls the Claude API. Would you have it talk to the agent directly or run the helper next to it?**

Either works in Python, so decide between less code and one less process. With spiffe-helper, a sidecar keeps the JWT-SVID (your workload's signed SPIFFE token) in a file that the Anthropic SDK reads. That route takes the least code and works in every SDK language.

With a token provider, you pass the SDK a function that fetches the JWT-SVID from the SPIFFE Workload API, and spiffe-helper is unnecessary. This requires a Workload API client library in the application's language. Python has a mature one in py-spiffe, and Go has go-spiffe. The Java SDK accepts no token provider, so Java services use the file.